**Q: We're wiring an MCP toolset into Claude's beta Messages API, and I see two config types with nearly the same name. How do they differ?**

They differ in scope and share the same fields. `BetaMCPToolConfig` is the configuration for one specific tool in an MCP (Model Context Protocol) toolset. `BetaMCPToolDefaultConfig` is the default configuration for tools in an MCP toolset. Each type has exactly two fields, `enabled` and `defer_loading`, and both are optional booleans. The following object is therefore a valid shape for either type:

```json
{
  "enabled": true,
  "defer_loading": false
}
```

Because both fields are optional, an object may also set only `enabled` or only `defer_loading`. Use the default type for the toolset's defaults and the per-tool type when configuring a single tool.